**Q: Return type of GET /v1/deployments/{deployment_id}?**

It's a `BetaManagedAgentsDeployment` object. That is what the Claude API's Get Deployment endpoint, in the Managed Agents beta, gives back for the deployment ID in the path.

The object represents a deployment: a configured instance of an agent, bound to an environment, credentials, initial events and an optional schedule so that the agent can run autonomously. In the JSON of a sample 200 response, the `type` field reads `"deployment"`. Here is an excerpt with the other fields omitted:

```json
{
  "id": "depl_011CZkZcDH3vPqd7xnEfwTai",
  "name": "Daily order report",
  "status": "active",
  "type": "deployment"
}
```

So `BetaManagedAgentsDeployment` is the name of the object type, and `"deployment"` is the value in the sample body's `type` field.